Some networks close a connection once it has been idle for a while. For a Go application waiting on a long non-streaming answer from the Claude API, that can end in a failure or a timeout with no response received. Setting `MaxTokens` high on a non-streaming call in the Anthropic Go SDK invites this problem. Requests expected to run long are better sent through the streaming Messages API, which the SDK exposes as `client.Messages.NewStreaming()`.